Trying a prompt on Claude Opus 5.6 from a terminal requires no SDK code. The request body can be typed as YAML and fed in through a shell heredoc:

```bash
ant messages create <<'YAML'
model: claude-opus-5-6
max_tokens: 1024
messages:
  - role: user
    content: Can you describe LLMs to me?
YAML
```

The same values can go in as flags instead: `--model` for the model ID, `--max-tokens` for the limit, and one `--message` per message, written like `--message '{role: user, content: "..."}'`. Either style calls the Messages API with the `ant` CLI command `ant messages create`.